**First host and added host: roles in a Docker Compose MCP tunnel**

"First host" and "added host" name the two roles in a Claude Enterprise MCP tunnel that runs on several Docker Compose hosts. The first host is simply whichever one you set up earliest. It ran the setup component, except when you use your own server certificate. An added host relies on the first host for TLS material: it uses that host's server certificate and its certificate authority (CA).